The Google Ads by Markifact plugin in the Claude marketplace includes one connector and three skills. Its connector, named Markifact, connects to `api.markifact.com`. The skills are `getting-started`, which gives guidance on the plugin's workflow, `google-ads`, which works with Google Ads through Markifact, and `google-ads-audit`, which runs a full Google Ads audit through Markifact.